Deciding whether the time has come to discuss a case's weaknesses with a client belongs to the clinic professor, so a routine status update is not the place to raise them. Jargon and legal analysis such as IRAC also stay out of what the client reads. These exclusions are instructions to Claude for client-facing drafts in the `status` skill, part of the legal-clinic plugin for law school clinics in Anthropic's GitHub repository anthropics/claude-for-legal.